Brewery-inventory software built on Microsoft's cloud has gained a reordering agent, and the keys for the distributors' systems currently sit in the agent server's database. The team prefers the Microsoft store that already holds their other keys.

Azure Key Vault is one of the secret managers that self-hosted Claude Managed Agents can use. The `secret_store` block in the server's settings file names the type, the vault's URL, and a name prefix:

```yaml
secret_store:
  type: azure_key_vault
  vault_url: https://my-vault.vault.azure.net
  prefix: cma-server-prod--
```

Secrets of new vault credentials then go to that key vault, with a reference left in the database. Because an Azure role covers a whole key vault and not a prefix, `vault_url` should point to a key vault that belongs to this deployment alone. The team should also run `cma-server validate-store` against it before relying on it.